A machine with Go 1.22 or newer can get the Claude Platform's official command-line tool through Go's own installer, while a machine with Homebrew can get it as a formula. Either route ends with a command named `ant`. With Go, check that the version meets the 1.22 minimum and then run:

```sh
go install 'github.com/anthropics/anthropic-cli/v2/cmd/ant@latest'
```

With Homebrew, the equivalent step is a single line:

```sh
brew install anthropics/tap/ant
```